Detailed rules on who sits on a Data Safety Monitoring Board (DSMB), what it is responsible for and how it is administered are left to a separate DSMB Charter. The protocol itself names the kind of safety oversight, its known duties for safety and data integrity, the makeup of the DSMB or Safety Monitoring Committee (SMC), how often interim data are reviewed, the final data analysis and the review method. This division is set by Section 10.1.6 of FDA-Clinical-Protocol-Template.md in Anthropic's clinical-trial-protocol skill.